With `input_examples`, a Claude API tool definition carries tool use examples: sample inputs that show Claude when to include optional parameters, which formats to use and how to structure nested inputs. User-defined tools and Anthropic-defined client tools accept the field. Server tools do not, and neither do the computer use and browser use toolsets.

```json
{
  "name": "get_weather",
  "description": "Get the current weather for a location",
  "input_schema": {
    "type": "object",
    "properties": {"location": {"type": "string"}},
    "required": ["location"]
  },
  "input_examples": [{"location": "New York, NY"}]
}
```